**Q: I've done sales writing for years, and I'd keep a cold email punchy and non-technical but make an enterprise proposal formal and detailed. Does the Brand Voice plugin agree?**

It does. Brand Voice, a Tribe AI plugin for Claude Cowork, includes a Tone-by-Context Matrix that gives each content type a level of formality, energy and technical depth, plus a key principle. Cold outreach is set at Medium formality, High energy and Low technical depth, under the principle "Hook fast, earn attention". An enterprise proposal is set at High formality, Medium energy and High technical depth, under the principle "ROI and precision". The two contexts differ on all three dimensions.